# Design Note: Describing Tools with Go Structs

When a Go application offers tools to Claude through the Anthropic Go SDK, each tool needs a name, a description and an input schema that states which arguments it takes. The schema can be derived from a Go struct using the `github.com/invopop/jsonschema` package.

The struct's `json` tag names the property and its `jsonschema_description` tag explains it:

```go
type GetCoordinatesInput struct {
	Location string `json:"location" jsonschema_description:"The location to look up."`
}

func GenerateSchema[T any]() anthropic.ToolInputSchemaParam {
	reflector := jsonschema.Reflector{
		AllowAdditionalProperties: false,
		DoNotReference:            true,
	}
	var v T
	schema := reflector.Reflect(v)
	return anthropic.ToolInputSchemaParam{
		Properties: schema.Properties,
		Required:   schema.Required,
	}
}
```

The generic helper reflects any type and copies two parts of the result, `Properties` and `Required`, into the SDK's `anthropic.ToolInputSchemaParam`.

A tool definition is an `anthropic.ToolParam`. The `Tools` field of `anthropic.MessageNewParams` takes `[]anthropic.ToolUnionParam`, so each definition is wrapped by pointer through `OfTool`:

```go
toolParam := anthropic.ToolParam{
	Name:        "get_coordinates",
	Description: anthropic.String("Accepts a place as an address, then returns the latitude and longitude coordinates."),
	InputSchema: GenerateSchema[GetCoordinatesInput](),
}
tools := []anthropic.ToolUnionParam{{OfTool: &toolParam}}
```

`Name` is a plain string, while `Description` is set through the `anthropic.String` constructor.

The struct is useful again when a tool call comes back. For a content block `block` whose variant, obtained from `block.AsAny()`, is an `anthropic.ToolUseBlock` named `variant`, the raw JSON arguments decode into it:

```go
var input GetCoordinatesInput
err := json.Unmarshal([]byte(variant.JSON.Input.Raw()), &input)
```

The application picks the function to run from `block.Name`, marshals that function's output to bytes `b`, and packages it with `anthropic.NewToolResultBlock(block.ID, string(b), false)`, which carries the ID of the call being answered.